Marcus, the lone engineer at a San Diego furniture retailer, triggers an agent from a timer on an old office machine. He would rather the platform started the job itself each weekday morning, in the shop's local time.

Claude Managed Agents (beta) lets him state the timing inside the Create Deployment request, `POST /v1/deployments`. The body takes a `schedule` object with three parts: `"type": "cron"`, a cron `expression`, and a `timezone` written as an IANA identifier such as `America/Los_Angeles` or `UTC`.

```json
"schedule": {
  "type": "cron",
  "expression": "0 9 * * 1-5",
  "timezone": "America/Los_Angeles"
}
```

This combination produces a report every weekday morning at 9:00 Los Angeles time. Each fire is offset by a small per-schedule jitter, so a run starts at or shortly after its listed time. A deployment whose `schedule` is null is manual-only.